Duplication is a pitfall of single-player AI, the setup in which each teammate uses AI on their own. Claude Academy's course "Building effective human-agent teams" shows repeat answers piling up on a made-up team when several people put the same question to their own AI, and those answers can differ from one another. The alternative is multiplayer AI, where one shared AI agent could answer the question once, in a place where everyone can see the reply.